The "start" skill, included in the KoalaFix plugin on the Claude marketplace, connects KoalaFix and shows what it does, in about a minute according to its listing. It is intended for situations such as a user having just added or installed KoalaFix, or a user asking how to start, set up, connect or sign in to KoalaFix.